An IT manager at a plastics moulder learns that someone has already published a connector for the plant's ERP system and wants it installed today, since it beats building one.

The Claude for Manufacturing plugin's access ladder, which ranks seven ways to reach a system, puts this at Tier 2: a community or third-party MCP server. It agrees that this is faster than building, but the server will see production data, so it gets "a real security review, not a glance." The evaluation answers seven checks:

1. Publisher, maintainer and last change
2. Licence and what it depends on
3. Transport, local `stdio` or remote
4. Where it runs and who hosts it
5. Read-only, enforced at the credential
6. Requested scope and where it sends data
7. Who owns the security review

Where the listing is silent on a check, the evaluation says *not found*.